Clinical Experience with Predicate/Similar Devices is part C4 of the Device Background in Anthropic's clinical-trial-protocol skill (healthcare plugin, repository anthropics/healthcare). Claude cites 3-5 published studies found in the skill's Step 1 research and adds real-world experience from registry data and post-market surveillance. The part also reports efficacy outcomes and the safety profile, adverse event rates and device complications from the predicate, and the gaps in evidence that the new study addresses.